When a canvas subscription fails in the Zoom Video SDK for Windows, a number from 0 to 6 gives the reason. According to the partner-built Zoom plugin's reference in anthropics/knowledge-work-plugins, 0 is `None`, 1 is `HasSubscribe1080POr720P`, 2 is `HasSubscribeTwo720P`, 3 is `HasSubscribeExceededLimit`, 4 is `HasSubscribeTwoShare`, 5 is `HasSubscribeVideo1080POr720PAndOneShare` and 6 is `TooFrequentCall`. In code, every one of these names carries the prefix `ZoomVideoSDKSubscribeFailReason_`, so reason 4 is written `ZoomVideoSDKSubscribeFailReason_HasSubscribeTwoShare`. The values make up the enum `ZoomVideoSDKSubscribeFailReason`, which reaches the app through the `onVideoCanvasSubscribeFail` callback.